Data residency, Claude Platform's set of controls over where inference runs and where data is stored, supports eighteen model IDs:

- Fable: `claude-fable-5-2`, `claude-fable-5-1`, `claude-fable-5`
- Mythos: `claude-mythos-5-2`, `claude-mythos-5-1`, `claude-mythos-5`, `claude-mythos-preview`
- Opus: `claude-opus-5-6`, `claude-opus-5-5`, `claude-opus-5`, `claude-opus-4-8`, `claude-opus-4-7`, `claude-opus-4-6`
- Sonnet: `claude-sonnet-5-6`, `claude-sonnet-5-5`, `claude-sonnet-5`, `claude-sonnet-4-6`
- Haiku: `claude-haiku-5-5`